Retry logic for structured outputs on Claude Opus 5.6 has to cover failures that arise from schema compilation. When a request includes a JSON output schema, the API compiles it, and that step can lead to an error response. The client's answer is to send the request again. This applies to two error codes, 429 and 529, and a migration to the model should handle each of them.